# Exercise: Match the Step to the Claude Managed Agents Tool

Claude Managed Agents (beta) runs Claude as an autonomous agent inside a sandbox and supplies it with built-in tools. In this exercise, an agent prepares release notes for a software project. Name the capability behind each step, then check the key.

1. Locate every file whose name ends in `.md`.
2. Find the lines in those files that mention a version number.
3. Run the project's build script.
4. Look up an upstream library's announcement and read the page.
5. Query the team's issue tracker, whose tools come from an outside provider.
6. Continue after the maintainer leaves the work paused over lunch.

## Answer key

1. **Glob**, one of the file operations. The set consists of read, write, edit, glob, and grep, all acting on files in the sandbox.
2. **Grep**, from the same set. Write or edit then produces the notes file.
3. **Bash**, which executes shell commands in the sandbox.
4. **Web search and fetch.** Search finds the announcement, and fetch retrieves the content at its URL. The developer may narrow both with an allowlist or a blocklist of domains, and doing so is optional.
5. **An MCP server**, which is how Managed Agents connects Claude to external tool providers.
6. **No tool at all.** The session, meaning the running agent instance, handles this. Sessions are long-running and resume cleanly after a pause, because conversation history, sandbox state, and outputs are stored server-side. The transcript stays until you delete it.